Two different model strings turn up in the settings of an aquarium shop's fish-care chatbot, one short and one ending in eight digits. The new maintainer wonders whether the bot has been using two models.

Both strings identify Claude Opus 4.5. `claude-opus-4-5` is the alias, the short name, and it is the preferred ID. `claude-opus-4-5-20251101` is the full dated ID. The maintainer can use the alias everywhere and confirm it with the Models API in the Python SDK:

```python
m = client.models.retrieve("claude-opus-4-5")
m.display_name
```

IDs should be copied exactly and never constructed, since incorrect ones cause API errors. Claude Opus 4.5 is also deprecated: it retires Jan 22, 2027 on the Claude API and the platforms that share its schedule, while Amazon Bedrock and Google-managed Google Cloud set their own dates. The suggested replacement is `claude-opus-5-6`.